Two shell commands put a full set of example harness hooks and an evaluator subagent into a Claude Code project. The first copies the `.claude` directory, and the second makes the hook scripts executable:

```bash
cp -r claude-code-config/.claude /path/to/your/project/
chmod +x /path/to/your/project/.claude/hooks/*.sh
```

Copying everything is optional, because no primitive depends on another and each can be cherry-picked separately. Either way, the files are examples to adjust rather than a turnkey harness. They come from anthropics/cwc-long-running-agents.